Rosa marked a shared templates folder on a Linux build server as view-only for Claude. A web developer connected to that server over SSH from a Code session, and a shell command edited a template anyway. The server already carries Claude Code managed settings from another team.

Those settings explain it. In Claude Desktop on 3P (third-party), an `allowedWorkspaceFolders` entry with `mode` set to `ro` makes a folder read-only for Claude. In Code, a device or SSH host with Claude Code managed settings limits only file tools, unless those settings set `parentSettingsBehavior` to `merge`. Rosa asks the other team to set it, knowing that shell commands are still only partly limited where the sandbox runs, and she uses operating system permissions for files that must not change.

A second exception applies to any read-only folder that holds Claude's own data, such as the home folder: it is enforced in tasks only.